**Q: I typed our bootstrap server URL into Claude Desktop's Settings myself. The server hands out a custom Bedrock endpoint, but the app seems to use the default one. What am I missing?**

Most likely your consent. Claude Desktop v1.30096.1 (2026-08-13) extended the `trustBootstrapDelivery` consent prompt, already shown for `inferenceGatewayBaseUrl`, to `inferenceBedrockBaseUrl` and `inferenceVertexBaseUrl`.

The change affected only users who entered the bootstrap server URL themselves, in Settings or in a local config file. Those users are asked once to allow a Bedrock or Vertex endpoint that the server delivers, and again if it changes. Until you allow it, the app uses the provider's default endpoint.

Managed deployments saw no change. That covers a bootstrap URL set by device management, or `trustBootstrapDelivery: true`.